**To be thorough I put `version` in my Claude Code plugin's `plugin.json` and also in its `marketplace.json` entry. That's the safe option, right?**

It's the opposite, so pick one place. When both are set, Claude Code goes with the value in `plugin.json` and gives no warning, which means editing only the marketplace entry changes nothing for your users. You can catch a disagreement between the two by running `claude plugin validate`, which reports it like this:

```
Entry declares version "<a>" but <path>/plugin.json says "<b>"
```

Remove one of the two fields so a single value decides the plugin's version.